**We have a BAA with Anthropic for the Claude API. Does that mean my team can paste patient notes into Claude Pro or use Claude Code on them?**

No. HIPAA readiness, the arrangement that lets an organization with a signed Business Associate Agreement (BAA) process protected health information (PHI) through supported Claude API features, leaves out both. The consumer plans, Claude Free, Pro, Max, and Ultra, are outside its scope, and Claude Code is also excluded. Patient notes should go only through eligible Claude API features from your HIPAA-enabled organization, so check your signed BAA for the features it covers before sending them.